**If compaction fails after `was not reviewed and did not run`**

The Claude Code auto mode denial `was not reviewed and did not run` announces an attempt to compact a conversation that is too long for the classifier. If that compaction fails, later actions the classifier can't check get one of two other messages:

* a `gave no verdict (the conversation is too long for the check)` denial
* the `Auto mode classifier transcript exceeded context window` message

For either one, run `/compact` at the prompt. If you turned auto-compact off, turn it back on so Claude Code compacts on its own next time.